**When my agent runs a bash command in a self-hosted sandbox, who decides to run it and who actually executes it?**

Claude decides and your worker executes. In Claude Managed Agents (beta), Claude stays on Anthropic's side and determines which tool to call next. The worker is a program that you run. It carries out the agent's bash and file tool calls on your machines and sends each result back. It can also serve custom tools, and it syncs the memory stores that are downloaded to `/mnt/memory/`. One platform limit applies to that last job: on Claude Platform on AWS and Claude Models on Google Cloud (Anthropic managed), only sessions in a cloud environment can use memory stores.